**Q: Okay, my Claude developer key exists in Canvas and it's switched on. How do I turn that into an actual installed app?**

Install the Claude LTI, the integration for Claude for Education, from the Canvas LMS admin settings:

1. Go to Admin -> Settings -> Apps.
2. Click "View App Configurations," then select "+ App."
3. For **Configuration Type**, choose "By Client ID."
4. Enter the Client ID that Canvas generated when you saved the Claude LTI developer key.
5. Click "Install" and refresh the course page.

Installing the app is the second of three stages. The last one takes place in Claude for Education, where an administrator enables Canvas under Organization settings > Connectors.